A freelance developer sells a small flashcard generator and pays for Claude through a Console account in her own name. She wants a script to log spending, learns that it needs an Admin API key, and finds no way to make one.

An individual Claude Console account cannot create an Admin API key. The step that comes first is setting up an organization, which is done in the Claude Console on the Organization settings page at `platform.claude.com/settings/organization`.

Her case differs from that of a developer whose company already has a Claude Console organization: that developer can use the Admin API with the company's organization. Once the freelancer has an organization, the legacy Usage and Cost API, which is part of the Admin API, is supported for it. For a new script, the recommended choice is the Usage and Cost Analytics API (beta).